**Reference notes: four founders on how Claude Code changes the way a company works**

Each entry records a claim made by a founder in "The Claude Code guide for startups" (August 20, 2026).

**Ryan Daniels, co-founder and CEO, Crosby — on who builds.** Daniels said, "Claude Code changed what it meant to be a lawyer at Crosby." In his account the lawyers hold the best product insights because they are the users. The guide adds that Crosby connected Claude Code to the tools and operating systems its lawyers already used daily.

**Kareem Amin, co-founder and CEO, Clay — on hiring.** Amin's position is that since software can be built for any role, every role is becoming an engineering role. Clay therefore hires "people who are tinkerers, who are interested in building."

**Mukund Jha, co-founder and CEO, Emergent — on shared knowledge.** Emergent keeps its Claude Code skills, which are reusable instruction files, in a GitHub repo that serves as a shared knowledge base. Jha said it quickly bootstraps a session with known details: where the database and data warehouse are, some schema information and overall company context. He accepts slightly outdated context files, provided the agent can quickly verify and course correct.

**Shachar Hirshberg, co-founder and CEO, Artemis Security — on operations.** Hirshberg ranked rebuilding how a company runs as a bigger unlock than racing to build AI products. He credited operating as an AI-native company with higher velocity and with letting Artemis Security help customers stop attacks at machine speed. His remarks accompany the guide's second principle, "Automate the tedium," under which agents own the mechanical 80% of the lifecycle and engineers handle cases needing judgment. The guide saw tighter AI integration across these startups' software development lifecycle stages than at others, and more purpose-built agents taking recurring tasks end-to-end.